**Calling List External Keys with curl on api.anthropic.com**

List External Keys, a beta organization endpoint of the Claude API, can be called from a shell with curl against the host `api.anthropic.com`. The request authenticates by placing an API key in the `Authorization` header after the word `Bearer`, here read from the `ANTHROPIC_API_KEY` environment variable. It also sends the `anthropic-version` header.

```bash
curl https://api.anthropic.com/v1/organizations/external_keys \
    -H 'anthropic-version: 2026-10-21' \
    -H "Authorization: Bearer $ANTHROPIC_API_KEY"
```